Because Discord usernames are mutable, the Claude Code Discord plugin does not identify allowed users by name. Its allowlist holds a numeric ID that stays the same permanently. Approving someone through the pairing-code flow fills in that ID with no manual step. Otherwise, `/discord:access allow <id>` adds a person directly and `/discord:access remove <id>` takes them off the list. Discord calls these IDs snowflakes, and a user snowflake looks like `184695080709324800`.